Each afternoon, Ingrid's hourly token chart trails off toward zero, and by evening those same hours have filled in. Her alert for sudden usage drops keeps firing for nothing. She reads the legacy Claude Enterprise endpoint `GET /v1/organizations/analytics/usage_report` with a `read:analytics` API key and `bucket_width=1h`.

The data is typically refreshed every 4 hours, and the response field `data_refreshed_at` marks the newest refresh that the request reads. Time buckets beyond that watermark are incomplete. For stable results, Ingrid sets `ending_at` to the `data_refreshed_at` value or earlier, so her alert skips the hours that the data doesn't fully cover yet. Earlier values can still be revised until about 7 days after their calendar month ends. A new integration should use `GET /v1/organizations/analytics/usage` in the Usage and Cost Analytics API.